# Single-record and batch association calls in HubSpot, compared

HubSpot's v4 associations API, as documented by the hubspot plugin in anthropics/claude-tag-plugins, links CRM records either one pair at a time or in batches. The single-pair paths begin with `/crm/v4/objects/`, and the batch endpoints are `POST` calls under `/crm/v4/associations/{from}/{to}/batch/`.

| Batch endpoint | Body | Maximum |
|---|---|---|
| `batch/read` | `{inputs:[{id}]}` | 1000 |
| `batch/create` | `{inputs:[{from:{id}, to:{id}, types:[...]}]}` | 2000 |
| `batch/archive` | `{inputs:[{from:{id}, to:[{id}]}]}` | none documented by the plugin |

The shape of `to` differs between the two write calls: it is a single object in `batch/create` and an array in `batch/archive`.

For one pair, the shortest way to link is `PUT /crm/v4/objects/{from}/{fromId}/associations/default/{to}/{toId}`. It needs no body because it applies the default (unlabeled) association type. Unlinking one pair uses `DELETE /crm/v4/objects/{from}/{fromId}/associations/{to}/{toId}`, which removes all associations between those two records rather than a chosen one.

A specific association type is identified by a numeric type ID, and the ID depends on the direction of the link. Among contacts, companies and deals, the built-in IDs pair up as follows. A contact points to a company with 279, or 1 for the primary association, and a company points to a contact with 280, or 2 for primary. A deal points to a contact with 3, and a contact to a deal with 4. A deal points to a company with 341 (primary 5), and a company to a deal with 342 (primary 6). The plugin's advice, when in doubt, is to confirm these live from `GET /crm/v4/associations/{from}/{to}/labels`.